The external key endpoints are one of two routes for registering and attaching customer-managed encryption keys (CMEK) on Claude Platform on AWS, and calls to them are authorized through IAM actions. The other route is the Claude Console, where keys can be registered and attached as well. In both cases the key must be an AWS KMS key.